At hand-off, subpoena-triage, a skill in Anthropic's claude-for-legal litigation-legal plugin, routes a subpoena by its classification. For a grand jury subpoena, Claude is told to stop, flag it for escalation and skip standard triage. For a civil investigative demand (CID), Claude flags that regulator-specific norms apply and recommends outside regulatory counsel. Otherwise it offers to create a matter, usually a yes because subpoenas are almost always material enough to track. If no legal hold has subpoena scope, it hands off immediately to `/legal-hold --issue`.